**"Add a cluster": the three steps for a Claude Enterprise MCP tunnel**

"Add a cluster" is the procedure that deploys the Helm chart as another install of an existing MCP tunnel.

1. Meet the Helm prerequisites, including the new cluster's IP allowlist entry and outbound connections.
2. Choose `gateway.replicaCount` (2 by default) for each cluster so that all installs total at most three tunnel clients, one per pod or host. Apply the change in each existing cluster whose count changes.
3. From a new directory, follow the Helm setup from start to end with the chosen count.